**Google Docs added to a Claude chat: syncing and lost access**

A Google Doc added to a Claude chat through the Google Drive connector continues to sync with the most up-to-date version in Drive after it is updated. If the user loses access to the document, its contents can no longer be viewed in conversations where it was previously added. The document preview is removed, while the conversation history is maintained.